**I scaled pods to zero for a restore and they came back. Why?**

*Kubernetes, self-hosted Claude Managed Agents, deployed through Argo CD. I'm preparing to swap in a restored database, and whatever I stop restarts on its own.*

Check whether automated sync is still enabled. A tool like Argo CD that manages your deployment can revert your changes and bring stopped components back up, and the swap needs the dispatcher, sandbox pods, and servers to stay down. Disable the tool's automated sync first, then stop the components again and rename the databases.

Don't re-enable sync right after the rename. Keep it disabled until two things are true: everything is running again, and the source that the tool syncs from matches what you actually deployed.